`Pending` in C# and Go, or `pending` in the JSON response, tracks work items that a self-hosted Claude Managed Agents worker (beta) has claimed without acknowledging yet. Since the worker helpers send the acknowledgment before processing starts, healthy operation keeps the number close to zero. Alert when it stays above zero over time, which points to a worker that stalled between the claim and the acknowledgment.